Moving data by hand from an AI's insights into a deliverable is a step that drops out when the agent works on the files itself, manipulating Excel models directly and generating PowerPoint presentations. Anthropic provides this capability under the name Native Office Integration, a tool in its Financial Analysis Solution (FAS) for institutions building financial services agents.